Testers of a used-car dealership chat, built on Claude Haiku 5.5, notice a pattern. A trade-in valuation finishes at the moment the customer types a question about financing. Claude answers the financing question and doesn't mention the valuation.

The valuation is an async tool call on the Claude API: it got a running result first, Claude ended its turn, and the app then packed the late result and the customer's text into one `user` message. That's the general rule for a result that's ready when the user writes, but Claude Haiku 5.5 disregards a late result more often when the user's text is in the same message.

For this model, split the delivery into two requests:

1. Send the ready `tool_result` in a request of its own.
2. After Claude's response, send the customer's text.